**Q: What are "async tools" in the Claude API for, and how can I tell which models have them?**

They address slow tool calls. With async tools, your application answers the call right away and delivers the actual result later, which suits something like a report generator that takes a long time to finish. Support varies by model, so query the Models API and read `async_tools.supported` inside that model's `capabilities` object.

Keep error handling around the request even when the flag is `true`, because the API can still reject it on other grounds. Two known cases are a tool call that can't be async and an organization that has HIPAA readiness enabled.